An administrator who wants to restrict everything Claude Code touches on company computers needs more than one control. File, host, and credential limits set for shell commands do not reach four groups of tools and programs: Claude's file and web tools, command hooks, local MCP servers, and other processes. These groups need separate controls outside the policy. The limits they fall outside of come from the organization's Bash sandboxing policy, which is delivered through managed settings and uses the operating system to restrict Claude's shell commands.